**Argument order in `claude plugin eval`**

`claude plugin eval`, which scores a plugin's eval cases in Claude Code v2.1.269 or later, is sensitive to where the target appears. Write the target ahead of `--tag`, `--allow-tools`, `--disallow-tools`, and `--json`. Placed after one of these options, it can be read as a tag, a tool name, or the JSON output path.

```bash
claude plugin eval formatter --allow-tools Bash Write
```